An agent that sorts maintenance tickets for an airline works well on Amara's laptop. Now she has hundreds of test runs to get through, and no teammate can reproduce her results.

What she lacks is an agent runtime, which Anthropic's article "Don't let infrastructure slow down your agent build" (December 14, 2026) lists as something to request in week one. The request is for a place to run the agent, usually a sandboxed container, plus the agent harness and the infrastructure that starts and manages runs. Anthropic says both evaluation and production should run there, since a score means less when the tested environment differs from the deployed one.

Platform and security teams usually own the runtime, so Amara takes the request to them. The security review of the sandbox and of its outbound network access is what can slow it down.